Seeing the words `DROP DATABASE` scroll past alarms a junior developer at a bike-parts wholesaler who is loading a backup of the company's stock-query agents. Only one more line follows, and then the prompt returns.

That output is the expected result. In a Docker Compose restore of self-hosted Claude Managed Agents, the load command first drops and creates a second database with `_restored` in its name, then fills it with `pg_restore`. A successful load prints these two lines with no error after them:

```
DROP DATABASE
CREATE DATABASE
```

The current database is separate and isn't harmed by the load. Had an error followed those lines, the developer would fix its cause and run the same command again, since it begins with `DROP DATABASE IF EXISTS` on the `_restored` database.